# Reply to a change request: moving an MCP tunnel's CA key out of the deployment

**Request:** "Our Claude Enterprise MCP tunnel was installed with a setup token. We now want the certificate authority (CA) key held outside the deployment. Can we change the running install to 'your own CA'?"

**Reply:**

Two parts of this plan need adjusting.

First, the target option. Moving from a setup token to "your own CA" wouldn't relocate the key, because both options keep it in the deployment. The option you need is "your own server certificate", the only one of the three under which the CA key is in your own certificate system.

Second, the method. To change the certificate option of a running install, you perform a second install that replaces the first. Please schedule the work as a replacement install.

The move also changes who looks after what. The server certificate below is the one for the tunnel stack's proxy, and the setup component is the part of the stack that handles it today.

| Item | Now (setup token) | After (your own server certificate) |
| --- | --- | --- |
| Location of the CA key | The deployment | Your own certificate system |
| Issuing the server certificate | Setup component | You |
| Renewing the server certificate | Setup component | You |
| Replacing the CA in time | You | You |

Once you issue the server certificate yourself, checking it is your job as well as renewing it.

Note the last row of the table. Even on the current install, where the setup component created the CA, replacing that CA in time for its expiry falls to your team, and it does under every option.